# Four Terms That Can Shift After Signing: A Comparison

A subscription can change while it runs. The saas-msa-review skill in the commercial-legal plugin of Anthropic's claude-for-legal repository has Claude examine several terms where the vendor can alter the deal after signature.

| Term | What can change | What the skill checks |
|---|---|---|
| Subprocessors | The list, over the life of the subscription | Current list (published, on request, unavailable); change notification (advance notice period or none); objection rights (blocking, notice-and-terminate, notice-only, none) |
| Service and features | The product, including deprecation of what was bought | Material adverse changes (right to terminate on material degradation, notice-only, unrestricted); deprecation notice period for features the team relies on; feature parity on replacement (same or higher price tier) |
| Incorporated policies | The privacy policy or terms of service (TOS) pulled in by reference | Whether AI training rights could be added by unilateral update |
| AI training opt-out | Its survival through renewals and TOS updates | Whether it covers all AI uses or only some; whether it is per-user or per-org |

The skill classes subprocessors as a data protection issue and considers them SaaS-specific precisely because the list does not stay fixed.

The last two rows belong to its AI/ML rights procedure. Its example of an implicit grant is the sentence "The parties agree to the Provider's Privacy Policy as updated from time to time," which it calls a training-rights grant waiting to happen. It raises the same concern about "service improvement" or "analytics" catch-alls and about "usage data" definitions that carve logs and telemetry out of Customer Data, putting them beyond data-use restrictions. On opt-outs, the skill notes that many vendors default to training and bury the opt-out in an admin console, so Claude is to check whether the contract makes the default explicit.